**Applying plugin changes in the desktop app, the Agent SDK or `-p` mode**

Plugin changes can be loaded into a Claude Code session even when it runs outside an interactive terminal, as in the desktop app, the Agent SDK or non-interactive mode with `-p`. Changes to a plugin's MCP servers are left out in those sessions, while all other changes go through. On Claude Code v2.1.260 or later, the way to trigger this is to enter the reload command straight into the session:

```
/reload-plugins
```